**Egress address: what the Owner adds**

The egress address of a Claude Enterprise MCP tunnel deployment, or of its forward proxy, belongs on the organization's IP allowlist whenever such an allowlist exists. An Owner is the one who adds it. Separately, the deployment's firewall has to allow DNS, along with outbound connections on TCP 443 to the required hostnames.